**The `effort` setting for Claude Sonnet 5.5**

`effort` is the field in the `output_config` parameter of a Claude Messages API request that controls how hard Claude Sonnet 5.5 thinks under adaptive thinking. It accepts five values: `low`, `medium`, `high`, `xhigh` and `max`. The default is `high`. In the Anthropic Python SDK it is passed to `client.messages.create` next to the thinking setting:

```python
thinking={"type": "adaptive"},
output_config={"effort": "medium"},
```